On Thursday afternoon, a product designer wants to follow up on something a colleague said in Monday's standup, which took place in the team's Slack channel. She would prefer not to dig up the old thread and paste it in before asking an assistant for help.

Claude Tag, Anthropic's product for tagging Claude in Slack as @Claude, has memory across threads and days within a channel. Its context can draw on previous conversations and on channel-scoped memory, meaning memory tied to that channel. Anthropic's own illustration is this same case: what happened in Monday's standup can still be referenced on Thursday, without anyone repeating it.

The designer can type @Claude in a new thread in that channel and refer to Monday's discussion directly.